# Annotated Response: Reading List Organizations Output from the Claude Compliance API

This cURL request asks the Compliance API for the organizations that a Compliance Access Key covers. The key needs the `read:compliance_org_data` scope.

```bash
curl --fail-with-body -sS \
  "https://api.anthropic.com/v1/compliance/organizations" \
  -H "x-api-key: $ANTHROPIC_COMPLIANCE_ACCESS_KEY" \
  -H "anthropic-version: 2026-10-21"
```

```json
{
  "data": [
    {
      "uuid": "5a1b2c3d-4e5f-6789-abcd-ef0123456789",
      "name": "Acme API",
      "created_at": "2025-07-15T14:30:00Z",
      "organization_type": "claude_platform"
    }
  ],
  "has_more": false,
  "next_page": null
}
```

**`data`** is the array of organization records, each with the four fields shown.

**`organization_type`** reads `claude_platform` here, so Acme API is a Claude Console organization. A claude.ai organization would show `claude_enterprise` on the Enterprise plan or `claude_team` on the Team plan. Every other kind of organization has `null`. The list of values can grow, and a value your code has never seen should take the same path as `null`.

**`has_more`** is `false`, so this page is the last. Had it been `true`, the next request would carry the `next_page` token, untouched, in the `page` query parameter. The directory endpoints page this way, in contrast to the Activity Feed and its `before_id`/`after_id` cursors.

A single response describes one moment. Repeating the call periodically reveals changes in organization membership, provided each pass reads every page. The Activity Feed offers a second view through the activity types `org_parent_join_proposal_created`, `org_join_proposal_decided`, `org_deletion_requested`, and `org_deleted_via_bulk`.